Each request from a screenplay feedback tool has two parts: a long script that stays fixed and a writer's question that differs every time. The developer wants to choose exactly which part Claude's API keeps for reuse.

Prompt caching, which caches large context to reduce costs, has two modes in the Claude API. Automatic caching is the recommended one, and its top-level `cache_control` caches the last cacheable block in the request. Manual cache control is the choice when fine-grained control is needed. There, `cache_control` is added to specific content blocks, the typed pieces of a prompt, in place of the top-level argument. This Python SDK call marks the block that holds the script:

```python
import anthropic

client = anthropic.Anthropic()
response = client.messages.create(
    model="claude-opus-5-6",
    max_tokens=16000,
    system=[{"type": "text",
             "text": "You are an expert on this large document...",
             "cache_control": {"type": "ephemeral"}}],
    messages=[{"role": "user", "content": "Summarize the key points"}]
)
```